**How the Claude API binds thinking blocks to a conversation**

A thinking block that Claude returns carries a `signature`. When an application sends that block back, the Claude API runs a prefix check, which concerns everything that came before the block: the `system` prompt, the `tools`, and the earlier messages. A block that fails the check produces a 400 `invalid_request_error` whose message opens with the position of the first failing block:

```text
messages.{i}.content.{j}: Invalid `signature` in `thinking` block. The block is bound to a different conversation. Remove the block, or set `thinking.block_binding.prefix_mismatch_behavior` to "drop_block".
```

Diagnosis is a comparison. Take the request that was sent when the model produced the block, and set its `system`, `tools`, and messages beside the ones that now precede the block.

Two intuitive responses do not work. A plain retry sends the same history and fails in the same way. Repairing the code that edited the history also leaves this conversation broken for as long as the edit remains in it. Prevention comes from an append-only history, in which new messages are added and earlier content is left alone, and that practice stops new conversations from failing.

An affected conversation can continue without any beta feature if the client removes blocks itself. The removal starts at the block named in the error and covers every `thinking` and `redacted_thinking` block that follows it, both in that message and in all later messages. The client then retries, and it keeps those blocks out of subsequent requests too.